A 400 comes back on the very first request of a photo-library helper. Its tools connect to cloud albums that the user may link later, so the developer had set `defer_loading: true` on every one of them, hoping to keep them all in reserve.

On the Claude API, deferring all tools can get a 400. If tools may ever be used in a conversation, at least one non-deferred tool should be declared from the first request. In this app, a tool that searches photos already on the device is always ready and can fill that role, while the album tools stay deferred.

The choice has to be made up front on models with preserved thinking, such as Claude Fable 5.1. The set of `tools` is part of the record that each `thinking` block is checked against, and a regular tool must never be appended mid-conversation.